**Q: I've built plenty of comps and expect multiples at two decimals with gridded borders. Is that what the comps-analysis skill produces by default?**

No on both counts. The comps-analysis skill in Anthropic's anthropics/financial-services repository suggests one decimal for multiples (13.5x) and no borders, for a clean, minimal appearance. Its other suggested conventions for a comparable company analysis are:

- Percentages at one decimal (12.3%), including margins (68.7%).
- Dollar amounts with no decimals and a thousands separator (69,632).
- All metrics center-aligned.
- Uniform column widths and consistent row heights.

These are defaults only. If you provide a template file or specify different formatting, such as two decimals and borders, the skill tells Claude to use yours instead.